`desktop_bootstrap.denied` is the audit event that a Claude apps gateway emits when it rejects a Claude Desktop bootstrap fetch. The event carries the user's identity and a reason, which takes one of three values:

* `not_configured`
* `policy_not_opted_in`
* `no_policy_matched`

Like the gateway's other audit events, it is written to stderr as a single line of JSON.